"It came to roughly $1,200 last month," the manager of a wedding-photography studio says of the Claude API tool that writes album captions. The developer has no usage and cost reports, only that one number and the code, and estimates that one lever could remove up to 25% of spend.

A bill total reported by the user sits in the same evidence tier as app-side `usage` logs. In that tier the savings ceiling, the most a lever could save, is claimed as a percentage of the current bill. Dollars appear only in a parenthetical of the form "(~ $Y at your reported $X/mo)". The developer's line therefore reads:

> Up to 25% of current bill (~ $300 at your reported $1,200/mo)

The 25% is the claim, and the $300 is the manager's own arithmetic on her figure. A dollar range labeled `measured` is reserved for analyses backed by the usage and cost reports.